An LLM gateway placed between Claude Desktop and the model provider has three duties if compaction is to work through it. It must stream responses, it must return the provider's `usage` object, and it must forward errors unchanged. Compaction is the step in which a session in the Claude or Code tab has the model summarize a long conversation and then continues from the summary.